Every word in a crossword publisher's puzzle database needs three candidate clues, and the developer has been sending the words to Claude one call at a time from a background script. Editors review the clues days later, so nobody is waiting on any single reply, yet the script pays full price for each one.

The Message Batches API on Claude Platform matches this kind of job. It accepts ordinary Messages API requests in a group through `POST /v1/messages/batches`, processes them asynchronously, and charges 50% of standard prices. The trade is time for money: answers don't come back on the same call, and the developer collects them once processing has ended. Most batches finish within 1 hour, with a maximum of 24 hours. In the Go SDK, the group is submitted with `client.Messages.Batches.New`.